**`%APPDATA%\Claude-3p\`**

`%APPDATA%\Claude-3p\` is where Claude Desktop versions earlier than 1.5186.0 stored third-party (3P) application data on Windows. On first launch after an update from one of those versions, the app moves the existing directory to `%LOCALAPPDATA%` automatically, unless `%LOCALAPPDATA%\Claude-3p\` already exists. Update any external tooling, backup jobs, or endpoint policies that reference `%APPDATA%\Claude-3p\`.